Before testing how hard a Claude model should work, a developer checks which `thinking` setting the application's requests carry, and then which effort levels the model accepts alongside it. Levels outside that accepted set are left out of the test. Within the set, those above the default get run along with those below it, even when the goal is lower latency. The resulting list is what the effort sweep, a comparison of effort levels on an eval, should cover.